**What exactly is the Tomorrow.io Weather MCP App that shows up in the Claude marketplace?**

The Tomorrow.io Weather MCP App is a Claude marketplace listing that puts weather information into Claude conversations as interactive widgets. Its description also calls it Tomorrow.io Weather Widgets. The widgets cover four subjects: weather, air quality, pollen, and wildfire risk. According to the listing, they show live forecasts and conditions for any location, and they appear inside the Claude conversation itself. A person could ask about the forecast in one message and about pollen or wildfire risk in the next, and get a widget for each answer.